# How the Compliance API describes changes to a project tag key

A tag key is a label category for Claude projects, such as a cost code, identified by a tagged ID like `tkey_01Ab...`. The Compliance API activity feed, `GET /v1/compliance/activities`, separates changes to a key's settings from changes to its list of values.

Settings changes arrive as `claude_project_tag_key_updated`. The `action` field names what changed, and four further fields report the resulting state, each only for particular actions.

- `allowed_values_type` tells which values the key accepts after the change. With "list", only values from the key's list are accepted. With "any", a value need not be on that list. A third value is "unspecified". The field is present only when `action` is "allowed_values_changed".
- `allow_on_chats_and_sessions` is true when people can now put the key on chats and sessions. It is null unless `action` is "allow_on_chats_and_sessions_updated".
- `require_on_chats_and_sessions` is true when an admin now requires the key on chats and sessions. It is null unless `action` is "require_on_chats_and_sessions_updated".
- `prompt_on_new_projects` is true when a person creating a project is now asked for a value. Two actions carry it: "prompt_on_new_projects_updated" and "unarchived", the action recorded when an archived key becomes active again.

Edits to the list itself have a type of their own, `claude_project_tag_key_values_updated`. It is recorded when values are added to the list, archived from it, or put back on it. The record names the key in `claude_project_tag_key_id` and reports three numbers: `added_count` for new values, `archived_count` for values archived, and `unarchived_count` for archived values returned to the list.

Switching a key to list-only and then adding five values therefore involves both types: the switch is a key update with `allowed_values_type` set to "list", and the additions are counted in `added_count`.